**Quick one: commands to start the conversational agent server from the Claude Cookbook's "Hosting your agent" recipe and confirm it's up?**

That is Tier 1b, the hybrid mode, in which a long-lived Python FastAPI server lets the Claude Agent SDK research agent continue conversations. Set `ANTHROPIC_API_KEY` in `hosting/.env` first, then run this from the `claude_agent_sdk/` directory:

```bash
cd hosting/docker && docker compose up --build -d
sleep 3
curl -s http://localhost:8000/health
```

A working server answers `GET /health` with status 200 and `{"status": "ok"}`. The compose setup also mounts `./sessions` at `/data`, which keeps transcripts across restarts. Remember that the server listening on port 8000 has no auth and trusts its callers, since authentication is left to a gateway.